**Right now I have the agent print its finished spreadsheet into the chat reply and I parse it back out. Surely Claude Managed Agents has a cleaner route?**

It does. In Claude Managed Agents (beta), have the agent save the file to `/mnt/session/outputs/` in its sandbox. Anything written there becomes available through the Files API, scoped to that session. In Python, filter the list by session ID with `scope_id`, which requires the `managed-agents-2026-04-01` beta header:

```python
files = client.beta.files.list(
    scope_id="sesn_abc123",
    betas=["managed-agents-2026-04-01"],
)
content = client.files.download(files.data[0].id)
content.write_to_file("result.csv")
```

An output shows up shortly after the agent finishes writing it, sometimes a few seconds after the session goes idle. List again after a short delay if it is missing. On Amazon Bedrock, sessions get files without the Files API.